**Q: I kick off long Claude Code tasks at my desk and then leave the room. Can I keep working on that same session from my phone?**

Yes, Claude Code has a feature for this called Remote Control. It links claude.ai/code, or the Claude app for iOS and Android, to a Claude Code session that is running on your own machine. You begin the task at your desk and then continue it from a phone, a tablet, or a browser on a different computer. Remote Control is offered on Pro, Max, Ultra, Team and Enterprise plans and does not support API keys. It applies to Claude Code specifically, and help with conversations in other Claude products is at the Claude Help Center (support.claude.com).